The findings template in the `incident-triage-runbook` skill, from Anthropic's "Ship Your First Managed Agent" workshop (anthropics/cwc-workshops), defines the JSON an agent saves to `/workspace/findings/<INCIDENT_ID>.json` when it was handed an incident id. It has ten top-level fields; `root_cause` and `impact` are nested objects and `timeline` is a list of timed events. The template, with its sample values, is:

```json
{
  "incident_id": "INC-0000",
  "service": "checkout",
  "title": "one line, what users saw",
  "root_cause": {"ref": "<sha or component>", "summary": "one sentence on the mechanism"},
  "timeline": [{"time": "14:31:18", "event": "what happened"}],
  "evidence": ["one fact per line, with the number or timestamp that proves it"],
  "ruled_out": ["what you checked that turned out not to be the cause, and why"],
  "impact": {"metric": "p99_latency_ms", "baseline": 65, "peak": 3640, "unit": "ms"},
  "fix": "the immediate remediation",
  "caused_by_incident": null
}
```